WIF stands for Workload Identity Federation, the non-interactive form of authentication on Claude Platform. Its intended users are CI, servers and containers. In the `ant` CLI, where a profile is a named authentication record, the profile configuration file has a federation block. The interactive alternative, `ant auth login`, runs a browser-based OAuth flow against the Claude Console and is meant for local development and scripting on a developer's own machine.